# Questions and Answers on the Zoom Video SDK for Linux

The answers below reflect the `video-sdk/linux` skill in the Zoom plugin for Claude.

**Can a session be recorded or broadcast?**
Yes. The SDK records sessions to Zoom cloud and streams live to RTMP endpoints, with YouTube given as an example.

**What does it offer beyond joining and leaving sessions?**
It provides in-session chat and command channels, live speech-to-text transcription, and subsessions, which is its breakout room support. Collaborative whiteboard features and screen share annotations are also included.

**How does a program obtain and start the SDK object?**
After `USING_ZOOM_VIDEO_SDK_NAMESPACE`, a call to `CreateZoomVideoSDKObj()` yields an `IZoomVideoSDK*`. Calling `initialize(init_params)` on it returns a `ZoomVideoSDKErrors` value.

```cpp
IZoomVideoSDK* video_sdk_obj = CreateZoomVideoSDKObj();
ZoomVideoSDKInitParams init_params;
init_params.domain = "https://zoom.us";
ZoomVideoSDKErrors err = video_sdk_obj->initialize(init_params);
```

**Which other parameters does the skill's pattern set?**
Besides `domain`, it sets `enableLog` to true, gives `logFilePrefix` a value (`"my_bot"` in its example), and sets `enableIndirectRawdata` to false. The fields `videoRawDataMemoryMode`, `shareRawDataMemoryMode` and `audioRawDataMemoryMode` each receive `ZoomVideoSDKRawDataMemoryModeHeap`.

**Where can the interfaces be looked up?**
The API reference is at marketplacefront.zoom.us/sdk/custom/linux/, and the official documentation is at developers.zoom.us/docs/video-sdk/linux/.

**Is there sample code?**
The skill points to the repository github.com/zoom/videosdk-linux-raw-recording-sample.